A person on a Pro, Max or Team plan who runs Claude Desktop on macOS, Windows or Linux (beta) is within the group receiving a browser inside Claude Cowork. Someone on an Enterprise plan belongs to that group only if an owner has enabled the feature. Not everyone receives it at the same moment, because the release is gradual, so it may show up a few days later for some users. The feature is called the built-in browser, and Claude uses it to work on websites in a panel beside a Cowork task.